**No progress reports for unknown or finished work in MCP**

A Model Context Protocol (MCP) server cannot make up a token to report on, and it cannot report against an operation that is no longer running. Version 2026-07-28 sets two MUST conditions: the token came from an active request, and the operation tied to it is in progress. The token is the `progressToken` value that a client supplies to ask for updates, and the messages restricted this way are progress notifications (`notifications/progress`).